**Q: `organization_id` is marked optional for retrieving a Claude plugin, so I can always leave it off, right?**

Not always. The parameter is optional in general, but a key with no organization of its own must always pass `organization_id` when calling `GET /v1/organizations/plugins/{plugin_id}` in the Claude Plugins API. Supply the organization's UUID or its `org_`-prefixed ID in the query string:

```bash
curl "https://api.anthropic.com/v1/organizations/plugins/$PLUGIN_ID?organization_id=$ORG_ID" \
    -H 'anthropic-version: 2026-10-21' \
    -H "Authorization: Bearer $ANTHROPIC_API_KEY"
```

A value in neither format returns a 400. The Plugins API covers Claude Enterprise organizations only, and not those with HIPAA readiness enabled.